# Troubleshooting: Claude is not reaching my logged-in site or desktop program

**Symptom:** You asked Claude to pull something from a portal that needs your login, or to work inside a program installed on your machine, and you got text back with no action taken.

**Check 1: Are you in Claude Cowork?**
Navigating your logged-in browser and operating your desktop apps are Cowork abilities, and Claude Chat, the turn-by-turn conversation mode, has neither. Cowork is the agentic way of working with Claude: it can run on your computer and finish work across your files, browser and tools. To switch, go to the home page and choose Cowork from the mode picker.

**Check 2: For websites, is Claude in Chrome connected?**
Browser navigation depends on that connection. Once Claude in Chrome is connected, Cowork opens pages as you, which covers vendor portals, internal dashboards and forms that sit behind a login.

**Check 3: For desktop programs, is computer use enabled?**
Computer use is what allows Cowork to open and operate native applications on your machine. With it enabled, Cowork can edit a PowerPoint, complete a form in a desktop tool or click its way through software that offers no API.

| Target | What Cowork needs |
|---|---|
| Pages behind your login | Claude in Chrome connected |
| Native desktop applications | Computer use enabled |

**New to Cowork?** Two suggested ways to begin are installing a plugin for your role and choosing an ambitious task that covers many steps, files or sources.